Students at an online language school keep clicking into lessons only to find that their camera or microphone access was never granted. The developer wants to catch this before anyone enters the room. The probe-sdk skill in the partner-built Zoom plugin for Claude, in Anthropic's knowledge-work-plugins repository, describes a fit called the Meeting Pre-Join Readiness Gate.

In this scenario the app runs Zoom Probe SDK diagnostics before it shows the Meeting SDK join button. The results then lead down one of two paths. Severe failures, namely no media permissions or a fatal network score, block the join. Recoverable failures bring up guidance and a retry path instead. A student with no media permissions is therefore stopped before joining, while one with a recoverable problem is told what to do and can try again.